**Triaging preserved-thinking findings from a router that uses several Claude models: which ones are our bugs?**

Sort them into two groups. In the first, the conversation was sent to a model that cannot read the `thinking` blocks an earlier model produced. The Claude API drops those blocks for that turn and reports `model_binding_mismatch`. Your harness did nothing wrong there; it is a routing decision, and the owner chooses whether to accept it.

In the second, the switch made your code change the history, for example by stripping thinking blocks or re-rendering `system` or `tools`. That is a harness bug and an ordinary prefix break: the conversation before a replayed block no longer matches what the block's signature recorded. Changing the request's `model` field is not itself an edit, so only the second group needs a code fix.